# Timeline: Claude Code 2.1.10 to 2.1.19 in the Terminal, VS Code and the SDK

**2.1.10.** A new hook event named `Setup` arrived for repository setup and maintenance operations. Any of three CLI flags can trigger it: `--init`, `--init-only` or `--maintenance`. In VS Code, plugin listings gained an install count display, and installing a plugin brought up a trust warning.

**2.1.14.** Bash mode, entered with `!`, received history-based autocomplete. Typing a partial command and pressing Tab completes it from the user's bash command history. VS Code users got a `/usage` command that displays current plan usage.

**2.1.16.** Two additions were specific to VS Code. One was native plugin management support. The other let OAuth users browse and resume remote Claude sessions from the Sessions dialog.

**2.1.18.** Keyboard shortcuts became customizable. Users can configure keybindings per context and create chord sequences, and the starting point is the `/keybindings` command. Documentation is at https://code.claude.com/docs/en/keybindings.

**2.1.19.** Session forking and rewind functionality were enabled for all users in VS Code. The SDK added replay of `queued_command` attachment messages, which are replayed as `SDKUserMessageReplay` events on the condition that `replayUserMessages` is enabled.

Across these five releases, four carried VS Code changes (2.1.10, 2.1.14, 2.1.16 and 2.1.19), while 2.1.18 listed customizable keyboard shortcuts as its addition.